Which Claude Code version a developer needs for an Enterprise Admin Console organization depends on how that organization signs people in. Where Claude Code signs developers in with in-app Workforce Identity or Entra ID sign-in, the floor is 2.1.345. With in-app Google sign-in it is 2.1.340, and otherwise 2.1.336 or later is enough. These numbers refer to the `claude` command, which the developer installs or updates before signing in. An update that won't reach the needed version calls for moving to the latest release channel, and VS Code users also bring their extension up to date.